`claude-mythos-preview`, the ID of Claude Mythos Preview, appears among the models that support extended thinking, but on one platform only: the Messages API on the Claude API, where its status is available. Amazon Bedrock (either variant), Claude Platform on AWS, Claude Models on Google Cloud and Microsoft Foundry do not list it for this feature. Extended thinking is the legacy setting in which `thinking.type: "enabled"` and `budget_tokens` give Claude a token budget for reasoning.